**Can an individual MCP tool, resource or prompt carry an icon or a website link?**

An icon, yes; a website link, no, in the design accepted for the Model Context Protocol (MCP). A single tool, resource or prompt can list its own images through `icons?: Icon[]`, an optional field on `Tool`, `Resource` and `Prompt`. The link to a website is held in `websiteUrl`, which belongs to the `Implementation` object alone. This split was set out in SEP-973 (created 2025-07-15, Final), and the current MCP specification is the authority on what applies today.